# How to report a security vulnerability in Claude Code

Claude Code is Anthropic's product, and a security flaw in it goes to Anthropic's security program. Anthropic manages that program through HackerOne, so a vulnerability report for Claude Code is submitted on HackerOne.

**Steps**

1. Check that what you found is a security vulnerability. A question about which authentication methods are permitted for your use case belongs with Anthropic's sales team instead.
2. Open Anthropic's HackerOne submission form at this address:

```
https://hackerone.com/4f1f16ba-10d3-4d09-9ecc-c721aad90f24/embedded_submissions/new
```

3. Use the form to report the vulnerability. This is the form Anthropic provides for reporting vulnerabilities, including those in Claude Code.

**Terms that cover your use**

The copyright notice published with the Claude Code documentation names Anthropic PBC, reserves all rights, and says that use is subject to the applicable Anthropic Terms of Service. Which terms are applicable depends on how you use Claude Code. Team, Enterprise, and Claude API users are covered by the Commercial Terms of Service at https://www.anthropic.com/legal/commercial-terms. Free, Pro, Max, and Ultra users are covered by the Consumer Terms of Service at https://www.anthropic.com/legal/consumer-terms. Anthropic's standard terms continue to govern Claude Code whichever platform it is accessed through, including a product that hosts it in a sandbox.